**Worked example: retiring a deprecated endpoint with a Claude Code project**

Anthropic's September 17, 2026 announcement of redesigned Claude projects, a beta in Claude Code, offered this case: a deprecated v1 endpoint has to be retired, and the work spans API, web and mobile repos.

*Setup.* The user connects the three repos and sets retiring the v1 endpoint as the goal.

*Delegation.* Claude creates one thread per repo. A thread is a Claude Code cloud session that works on its own branch and copy of the repo.

*Work.* The threads migrate the callers, run the tests and open pull requests (PRs). Opening PRs and running tests is what a thread does when repositories are connected; given documents, a thread reads them and drafts.

*Result.* Claude tells the user which PRs need to merge first.

The case follows the general pattern of a redesigned project. The user describes what needs to get done, and Claude scopes the request, delegates, coordinates parallel threads, reviews the outputs and assembles the finished result, checking in and following through along the way. The user can steer at any point, including from a phone, and the project keeps working once the user has left the computer.

Anthropic's other example sets the goal of reducing an app's checkout p75 (75th percentile) latency. There the user asks Claude to profile each endpoint, test optimizations and open PRs in parallel threads.

One caution holds for any parallel work. The project's coordinator, which directs the threads, keeps work organized, but if threads work on the same code, the overlap is resolved as a merge conflict like in any other PR.